A CFO who wants to check a variance analysis at any time and see current figures is poorly served by a document, since a document captures a single moment. Claude Cowork can instead publish the same view as a link that reads the actuals through a connector and displays the latest numbers on each opening, with every viewer connecting their own account. Cowork calls this published view an artifact.